**Q: Surely a chatty, multi-step Claude agent that needs real effort should end up on a small model to save money?**

That is often backwards. If the round-0 diagnostic (the workload check run before a model × effort cost search) shows heavy output, many turns per task, and results that shift with effort, expect the cheapest acceptable configuration near the low-effort cells of the top model tiers. Stronger Claude tiers tend to spend fewer tokens on the same task, which is a measured direction rather than a fixed amount. Budget your repeat runs on those top-row, low-effort cells. Treat this as an expectation only: the pattern was measured at list prices on ordinary-sized tasks and is benchmark-dependent, so confirm it on your own eval.